The SuperBooks connector, which links Claude to the SuperBooks bookkeeping software, handles every connection through OAuth with per-scope consent, according to its listing in the Claude marketplace. Per-scope consent means the user approves each scope of access. The listing also states that a tool whose scope the user did not grant is never offered.